Until August 5, 2026, Claude Code's client-side hooks were the only native inline enforcement available for Claude. Anthropic described this as a gap, because security teams require an inspection point under their own control on each channel where employees can move sensitive data. To meet that requirement across Claude Enterprise surfaces, Anthropic launched a beta feature on that date named inference hooks.